# Worked example: rating an LGPL library in a desktop app

Suppose a team ships a proprietary desktop app that depends on a library under LGPL-2.1, and reviews it with the `oss-review` skill from the ip-legal plugin in Anthropic's claude-for-legal repository.

A desktop app is a distributed binary. For that model the skill lists GPL, LGPL, MPL and EPL as triggering on distribution, along with permissive attribution, so LGPL is in play. Had the product been a SaaS offering, the list would instead have been AGPL's network trigger, permissive attribution in any UI, and SSPL, BUSL or Elastic if repurposed as a competing service.

The dependency gets a memo block headed by package@version and license, followed by its classification, a checklist of obligations for the deployment, and these two lines:

```markdown
**Risk:** 🔴 Critical | 🟠 High | 🟡 Medium | 🟢 Low

**Recommendation:** [Comply with obligations | Replace with [alternative] | Remove | Attorney review before shipping | Seek commercial license from [vendor]]
```

The risk line cannot be filled in until the linking is known. If the library is statically linked, the works form one binary, a strong signal that copyleft triggers, and the skill's rating is Critical. If it is dynamically linked, the works remain separable, LGPL explicitly allows the arrangement ("work that uses the Library"), and the rating is Low. The skill describes "LGPL — weak copyleft, linking rules vary," offered without this analysis, as the answer that gets an engineer sued.

Other arrangements would be weighed differently. Included headers or inline functions can create a derivative work depending on quantity, while a subprocess or IPC over well-defined interfaces generally does not. Dynamic linking to GPL code is contested, with the FSF calling it derivative and others disagreeing.